**Library marketplace**

The library marketplace is the default destination for plugin uploads in a Claude Enterprise organization: when an upload through the Plugins API names no marketplace, it goes there. A marketplace is a container of plugins, and this one is owned by the organization and has the source `manual`, meaning its plugins are uploaded rather than synchronized from Git. It is created the first time something is uploaded to it.